`GET /v1/sessions/$SESSION_ID` returns the details of one Claude Managed Agents session, and `GET /v1/sessions` lists sessions. Managed Agents is in beta, so both raw HTTP calls carry the common Managed Agents headers, among them `x-api-key`, `anthropic-version: 2026-10-21` and `anthropic-beta: managed-agents-2026-04-01`.

```bash
HEADERS=(
  -H "Content-Type: application/json"
  -H "x-api-key: $ANTHROPIC_API_KEY"
  -H "anthropic-version: 2026-10-21"
  -H "anthropic-beta: managed-agents-2026-04-01"
)

# One session
curl https://api.anthropic.com/v1/sessions/$SESSION_ID \
  "${HEADERS[@]}"

# List
curl https://api.anthropic.com/v1/sessions \
  "${HEADERS[@]}"
```